**`skills.s3_mount.s3_uri` in `anthropic_beta_bedrock_agent`**

`s3_uri` identifies the S3 folder in `skills.s3_mount` of `anthropic_beta_bedrock_agent`, the Anthropic Terraform provider's resource for a Managed Agents agent on Amazon Bedrock. It is written as `s3://bucket/folder/` with one or more folder names. The value can be up to 1024 characters, counted with any `{session_id}` template variable filled in. The bucket must be a general purpose bucket, given by its name and not by an access point alias.

```terraform
s3_uri = "s3://bucket/folder/"
```